**Q: If I set `CLAUDE_STREAM_IDLE_TIMEOUT_MS` to 900000, Claude Code cuts a silent stream at exactly 15 minutes, right? Our Claude apps gateway upstream isn't `provider: anthropic`.**

No, the stream lasts longer than that. Behind a Claude apps gateway whose upstream is not `provider: anthropic`, a stream can stay on pings alone, as it does while Claude thinks, for about 7.5 minutes longer than the value you set.

| `CLAUDE_STREAM_IDLE_TIMEOUT_MS` | Time on pings alone |
| - | - |
| `300000` (default) | About 12.5 minutes |
| `900000` | About 22.5 minutes |
| `1800000` | About 37.5 minutes |

Your `900000` therefore gives about 22.5 minutes. These times don't apply when `provider: anthropic` is a model's only upstream, which has its own figures.